Consider a coding agent on Claude Managed Agents (beta) whose task never calls for fetching a page or searching online. Web access is meant to be enabled only for jobs that require it, so this agent should have both web tools disabled. Anthropic's Rust SDK gives each tool a config type in `anthropic::types::beta::agents`: `BetaManagedAgentsWebFetchToolConfigParams` and `BetaManagedAgentsWebSearchToolConfigParams`.

```rust
let fetch_off = BetaManagedAgentsWebFetchToolConfigParams::new().enabled(false);
let search_off = BetaManagedAgentsWebSearchToolConfigParams::new().enabled(false);
let toolset = BetaManagedAgentsAgentToolset20260401Params::new()
    .add_config(fetch_off)
    .add_config(search_off);
```

The toolset is then attached to the agent's params with `.add_tool(toolset)`.